The tool set at the end of a summarized stretch of messages can differ from the `tools` in the request. Under the Claude API's compact-2026-09-04 beta, the summary block records the steps from one to the other as `tool_addition` and `tool_removal` entries, and callers return the block without edits. Returning `[]` or `null` for this list is treated the same as omitting it. The list is the `tool_changes` field of the `compaction` block.